`contact_center.user_status_changed` and engagement events in Zoom Contact Center sometimes appear missing, and a documented event name may not fire as expected in a given lifecycle. The Zoom plugin's Contact Center reference advises attaching listeners before the channel or session starts. It also advises verifying event coverage for the specific channel and engagement phase, and confirming that network or security layers are not blocking webhook deliveries.